Marcus, a freelance developer, pasted his access credential straight into a Claude Code plugin's configuration to get a quick test working. Now he plans to distribute the plugin and asks where that secret belongs.

According to the server types reference in the mcp-integration skill of the plugin-dev toolkit, tokens for MCP (Model Context Protocol) servers should never be hardcoded. They should come from environment variables. In the server entry, a placeholder such as `${API_TOKEN}` stands where the literal value was:

```json
{
  "internal-service": {
    "type": "http",
    "url": "https://api.example.com/mcp",
    "headers": {
      "Authorization": "Bearer ${API_TOKEN}"
    }
  }
}
```

Marcus deletes the pasted string, writes the placeholder into the `Authorization` header, and sets `API_TOKEN` in his environment. The configuration file now holds the variable's name and not the token itself.